`cold-call-prep` is a skill included in the Law Student plugin in the Claude marketplace. It prepares a student for a cold-call, the situation in which a professor calls on a student in class. The skill predicts the professor's likely questions and drills them Socratically, by putting questions to the student. It flags the points where the student is shaky, so the student knows what to re-read before class.